While tracing an odd result in Anthropic's PHP library, a backend developer ends up deep in its core folder and thinks a two-line edit there would solve his problem. He wants to know whether a reviewer would accept it.

That depends on the file. In the Anthropic SDK for PHP, `src/Core/Concerns/SdkModel.php` and the directory `src/Core/Conversion/` are written by the generator. REVIEW.md in anthropics/anthropic-sdk-php lists a change to either among the issues to report as Important, alongside functional bugs. The rule appears under "This repository's own rules" and makes no allowance for the size of the edit. If his pull request touches `SdkModel.php` or anything inside `src/Core/Conversion/`, the reviewer is instructed to flag it because those paths are generator-written code.